How new numbers get into a slide depends on where the deck lives. A deck open in the PowerPoint add-in can have its text runs, table cells and chart data changed on the spot. A deck uploaded in chat has to be edited by regenerating the slides that change, with all other elements preserved, and writing them back. Because the mechanism differs while the intent stays the same, the deck-refresh skill in Anthropic's pitch-agent plugin (anthropics/financial-services) instructs Claude to identify its environment first. The skill supports both.